Two levers change how much Claude reasons when it uses adaptive thinking and picks its own depth for each Claude API request. Prompt wording is sensitive to the exact words, and a line that has no effect should be replaced with a more direct one. The calibrated lever, and the one to prefer, is effort, which sets how often and how deeply Claude thinks. One caution applies when cutting back: a request for less thinking can make answers worse on tasks that need the reasoning.